Tomasz maintains a small onboarding script that reads values out of the link Claude Code prints when a developer signs in to claude.ai. After his team upgraded, the script stopped finding what it looked for, because the link had become far shorter.

That shortening came in Claude Code 2.1.330, which made the claude.ai sign-in link shown by `/login`, `claude auth login` and `claude setup-token` much shorter. The same release added an environment variable that prints the full link instead:

```bash
CLAUDE_CODE_FULL_SIGN_IN_LINK=1 claude auth login
```

`CLAUDE_CODE_FULL_SIGN_IN_LINK=1` is meant for two situations: when a script reads values from the link, as Tomasz's does, and when the short link shows an error.